Files API listings of Claude Managed Agents (beta) output files lag slightly behind the agent's writes. A file shows up shortly after the agent finishes writing it, and sometimes that is a few seconds after the session has gone idle. When an expected file is absent, repeat the list request after a short delay. Presence in the list carries a guarantee: a listed file has completed its upload.